**Links that lead out of the working directory**

A path can look as if it belongs to your project while a symbolic link sends it somewhere else. If Claude tries to write through such a path and it resolves outside both the working directory and `additionalDirectories`, Claude Code doesn't auto-approve the write, even in a local session where file edits normally go through unprompted. The reason is the symlink check, which every path passes through in `acceptEdits` mode.